Claude models were the most popular choice among developers configuring EVI, Hume AI's voice-to-voice AI platform. Anthropic's Hume AI case study reports that developers created hundreds of thousands of custom EVI configurations and that Claude models made up 36% of all specified AI model selections. The percentage covers Claude models as a group.